Pointing an existing self-hosted Managed Agents worker at Claude Platform on AWS means revisiting how it authenticates. If its credential is an environment key generated in the Console, the AWS endpoint will not accept it. On this service, which Anthropic operates with AWS IAM access control, workers use IAM/SigV4 or an AWS-Console API key plus a managed policy. That policy is named `AnthropicSelfHostedEnvironmentAccess`.